**In Anthropic's HR plugin, "pipeline velocity" means how many candidates get from one stage to the next, correct?**

Not quite, because that mixes two metrics. The `recruiting-pipeline` skill in the human-resources plugin (in Anthropic's anthropics/knowledge-work-plugins repository) defines pipeline velocity as days per stage, which makes it a measure of time. Movement between stages is covered by conversion rates, which the skill defines as stage-to-stage drop-off, for example the candidates lost between Screen and Interview. A third metric, source effectiveness, answers a different question again: which channels produce hires. All three are on the skill's list of five metrics to track.